A PHP site for locksmith apprentices streams Claude's answers and saves each finished one to a study log. Now and then the log shows the same answer twice in a row, and once, on an opening question, it saved nothing. Each case was a turn that ended in `stop_reason: "refusal"`.

The site uses the SDK helper for message threads, a Claude API beta (header `message-threads-2026-08-12`) that keeps a conversation on the server between turns. After streaming, it reads `$thread->lastMessage()`. Following a refusal, that call still hands back the previous turn's response, or nothing if the refused turn was the first. The refusal appears in the stream's events, so the code should look for it there before writing to the log.

The same holds in three other SDKs: `thread.LastMessage` in C#, `thread.LastMessage()` in Go, and `thread.lastMessage()` in Java.